# Design note: requested and permitted subagent models in Claude Code

A Claude Code subagent's model depends on what is requested and on whether settings permit it.

## The request

When more than one source sets a model, the earliest in this list wins: the per-invocation `model` parameter Claude passes at start, then the `model` field in the definition (including `inherit`), then the `CLAUDE_CODE_SUBAGENT_MODEL` environment variable, and finally the main conversation's model. For a nested subagent, one spawned by another subagent, that last fallback is the spawning subagent's model. An installed mod that sets a model in its `agent.spawn` hook replaces the per-invocation parameter with its own model.

## The allowlist

The `availableModels` setting is an allowlist of models. If it blocks the model set for a subagent, Claude Code substitutes another. The rule covers subagents other than `web-fetch` and tries three options in turn:

1. **Stay in the family.** A blocked family alias, such as `opus`, becomes the newest permitted version of that family. This works only on providers that support the substitution.
2. **Use the environment variable.** If `CLAUDE_CODE_SUBAGENT_MODEL` is set, its model is used, subject to these same rules.
3. **Use the parent.** That is the main conversation's model, or the spawning subagent's model for a nested subagent.

## Visibility

In an interactive session, a top-level subagent whose model was blocked produces a notice stating which model was requested and which replaced it. To get a specific model, edit the blocked value so that it names one the allowlist permits.